**There's an `x-should-retry` header on a 500 I got from the Claude API. Does it matter?**

Yes, read it before you resend anything. A 500 `api_error` is an unexpected error internal to Anthropic's systems, and when the response's `x-should-retry` header is `false`, you shouldn't retry the request. The SDK follows that header by itself, while a client built without the SDK has to honor it in its own code.

Should the error persist, contact support and give them the request ID, which the JSON error body carries in its `request_id` field. Also verify the error type: a 500 whose type is `timeout_error` is a timeout, and for long-running Messages API requests the answer to that is the streaming Messages API.